An automated test at a parcel-locker company updates Claude's shared Slack guidance and verifies it two ways: it reads back what applies in the channel, and it checks a piece of work that Claude began before the update. Both checks fail although the update succeeded.

Neither place shows the change. The guidance is the instructions of a Claude Tag Bundle, and a Bundle's instructions never appear in a Slack channel's or workspace's settings, even when you read what applies in a channel. Running sessions also keep the instructions that they started with, so work already under way doesn't pick up the new text.

The test should read the Bundle itself, whose `beta_claude_tag_bundle` object holds the instructions, and leave sessions that started before the update out of its checks. The Claude Tag API is in beta, for Claude Enterprise organizations only.